Porting an admin tool from Java to PHP, a developer at a hotel-linen supplier found that most property names carried over but `bundleId` did not.

The Claude Tag API (beta, Claude Enterprise organizations only) spells Bundle credential fields differently per SDK. Java and PHP share camelCase for ordinary fields: `displayName`, `allowedHosts`, `pathPrefixes`, `readOnly` and `lastUsedAt`. They part ways on ID fields. C# and Go use PascalCase, as in `DisplayName`, `AllowedHosts`, `Auth` and `ID`.

| API field | Java | PHP | C#, Go |
| --- | --- | --- | --- |
| `bundle_id` | `bundleId` | `bundleID` | `BundleID` |
| `bundle_credential_id` | `bundleCredentialId` | `bundleCredentialID` | `BundleCredentialID` |

The PHP port needs a capital `D` in both names. The second one matters in delete handling, since a delete returns the removed credential's ID in that field.